`quickdesign video subtitle`, the captioning command of the QuickDesign CLI, offers five style presets through its `--style` flag: `default`, `tiktok`, `minimal`, `karaoke` and `reels-pop`. Leaving out `--style` applies `default`, which sets bold white Montserrat at size 65 with a yellow highlight and a 2 px black stroke. Those captions sit at the bottom of the frame, show 5 words per line and have animation turned on.

```bash
quickdesign video subtitle ./final.mp4 -o ./final-subbed.mp4 --wait
```